**Fixing async tool errors on a message thread by replaying**

Some async tool errors in the Claude Messages API call for adding the wait tool's entry to `tools`, and others for rewriting async calls as ordinary ones. On a message thread, both kinds of fix go through a new create request that replays the conversation, with any edits made in the copy that you hold. For the wait tool declaration, the reason is a limit on the continue request, which cannot include `tools`.